A company signing a new Claude Enterprise contract can't choose Chat-only seats, and it can't choose Standard or Premium seats either, since those legacy types are closed to new contracts. Existing customers on the two legacy plan types move off them when their next renewal comes. New and renewing customers arrive at the same model, the single Enterprise seat.